**Tool input rewritten after the classifier's review in Claude Code**

In Claude Code auto mode, a server-side classifier reviews tool calls. If a hook edits a call's input once that review is done, the input that would run differs from the input that was reviewed, and the call is denied. The edit may come from a `PreToolUse` settings hook, or from a `turn.step` or `tool.call` hook in a mod, and the denial leaves the responsible hook unnamed. The reason attached to the denied call is:

```text
a hook changed this call's input after the model wrote it
```